An interior designer in Denver receives three things from a client in one afternoon: a close-up picture of a tile, a snapshot of a hotel bathroom, and a link to a vinyl plank the client likes but wants to compare. None of it comes with a clear order.

Each of these is a starting point that the Flume plugin for Claude accepts. Flume finds and prices ceramic and porcelain tile and vinyl flooring for US projects. From the close-up, it can find products that look like the photo. From the bathroom snapshot, it can identify the tiles in the room. For the vinyl plank, she pastes the product link and asks for alternatives. If the client later remembers only what a product was called, Flume can also find alternatives from a product name.